**Recognizing a successful file deletion in the Claude API**

A JSON body with just a file ID and the type `"file_deleted"`, delivered with HTTP status 200, is what success looks like when a file is removed through the Claude API:

```json
{"id": "file_011CNha8iCJcU1wXNR6q4V8w", "type": "file_deleted"}
```

In this sample, the file with ID `file_011CNha8iCJcU1wXNR6q4V8w` has been deleted. A response of this shape comes from the Delete File endpoint, `DELETE /v1/files/{file_id}`, which is listed in the beta API reference.